# Glossary: four terms for threat-modeling async tools

These entries apply to async tools on the Claude Messages API, which need no beta header of their own. The running example is a coding agent on `claude-opus-5-6` with a slow `run_tests` tool.

**Late result.** Your application first answers a slow call with a `tool_result` block whose `status` is `"running"`, then sends a second `tool_result` block for the same call once the work finishes. That second block may land many messages after the call. Every tool is exposed to prompt injection, but this distance makes it more likely that someone can pass off fake text as the tool's answer.

**Indirect prompt injection.** An attack in which instructions meant to redirect Claude are planted in content that a tool brings in from somewhere you don't control. Tickets, emails, build logs and fetched pages are typical carriers.

**Look-alike result.** Text that Claude mistakes for the outcome of a call that is still running. It has two routes. One is another tool's output, such as a build log with a line claiming that all tests passed; Claude sometimes accepts it as real, and the API can't prevent that. The other is outside text in a `user` message, such as a relayed message or a log that a user pastes. The second route stays open even if your application delivers results only in `tool_result` blocks.

**Residual influence.** What an attacker keeps after you enforce checks in your own code. Tool output can't get past those checks. It can still sway which already approved step Claude chooses, which value from your list it uses, and when it acts. If two deploys are approved, injected text may affect which of them Claude requests first.